An overnight job that rotates the secret for signed event deliveries failed, and the log left Lucía, the on-call engineer, with only "403". She wants the job to record something more specific next time.

The job calls the Claude API endpoint `POST /v1/organizations/webhooks/{webhook_endpoint_id}/regenerate_signing_secret`, which replaces an organization webhook endpoint's signing secret. This endpoint can fail with the error code `sandbox_egress_restricted`, which has HTTP status 403. The code is found in the response body, as the value of `error.details.error_code`, so Lucía should log that field alongside the status.

Her handler also needs a fallback branch, because the endpoint can return the API's general HTTP errors as well. A `404` has its own causes: the beta header `anthropic-beta: webhooks-2026-10-07` is missing, or Anthropic has not yet turned organization webhook endpoints on for the organization. This beta feature is unavailable to organizations with HIPAA readiness enabled.